A junior estimator is relieved to learn that the date her customer asked for looks workable. Her manager asks what could still knock it over, and she needs an answer.

For this case, the quote-build skill in Anthropic's Claude for Manufacturing plugin gives Claude a two-part instruction. If the requested delivery date can be met, Claude should say so and also say what the date depends on. The skill notes that the dependencies are usually material arriving and the current load holding, where load means the work already committed on the job's work centres. The yes follows a check of added hours, existing load, material lead time and outside processing lead time. The estimator can tell her manager that the date holds and name the conditions that it rests on.